Evaluating a product, process or feature for patents that might block it can begin with a structured first look at those potentially blocking patents. The IP Legal plugin in the Claude marketplace supplies this step as freedom-to-operate (FTO) triage, which its listing distinguishes from an FTO opinion. Among the plugin's skills, the one responsible for this first look is `fto-triage`.